Computer use on Team and Enterprise plans, where it is in public beta, has two extra requirements in the Claude Desktop Code tab. The app must be Claude Desktop v18.33141.0 or later, and an Owner must turn on computer use in **Organization settings > Capabilities**. Some organizations can't turn on computer use at all. The feature lets Claude open apps and control the screen.